After weekend maintenance, a bioinformatician's home directory is no longer mounted on the lab's compute server. He reopens Friday's SSH session in Claude Desktop and gets a card reading `<host> doesn’t have this conversation`, with the server's name in place of `<host>`. The **Start fresh** option looks tempting.

He should hold off if he wants Friday's conversation back, because after **Start fresh** the session can't return to the earlier conversation. The card means that Claude Code didn't find the conversation's saved history, which by default is under `~/.claude/projects/` on the remote machine.

The fix is to restore `~/.claude/projects/` if it's missing for his SSH user. In his case that means getting the home directory mounted again. Once the folder is back, he selects **Try again**. If the card keeps reappearing, he gets Desktop's logs.